A warehouse systems engineer, Olu, automates an old inventory screen where reaching a row means tapping the down arrow twelve times. He would like that to be one call through the Claude API.

`BetaComputerKeyInput`, the input of the `key` action in the Claude API beta computer toolset, covers this with two fields. `text` is a string holding the key or key-combination to press. `repeat` is optional, may be a number or null, and gives the number of times to repeat the key press. It defaults to 1, with a minimum of 1 and a maximum of 100.

```json
{"text": "Down", "repeat": 12}
```

This input presses the down arrow twelve times. With `repeat` left out, the key is pressed once. A row 150 presses away would exceed the maximum of 100, so one `key` call could not reach it.